**Q: I counted the rows from the connector requesters endpoint to get the number of people who want a connector, but one name shows up twice. Is that a bug?**

It isn't. List Connector Request Requesters, in the beta Connectors API for Claude Enterprise organizations, returns one entry per request, not one per person. A member who asked again after a decision was made on an earlier request gets a separate entry for each ask. To count people, deduplicate on the `actor` of each entry.

Two other rules affect your count. The list covers only current members of the organization, so requests from people who are no longer members don't appear. And when no current member has asked for the connector, `GET /v1/organizations/connector_requests/{directory_connector_id}/requesters` responds with `404`.